**Q: For captions in the Zoom Windows Meeting SDK, including `meeting_service_interface.h` is enough, isn't it?**

No, a second header is required too. The Windows captions guide in the Zoom plugin, a partner-built Claude plugin from Anthropic's knowledge-work-plugins repository, lists two required headers for closed captions and live transcription:

```cpp
#include <meeting_service_interface.h>
#include <meeting_service_components/meeting_closedcaption_interface.h>
```

The missing one in your setup is `meeting_closedcaption_interface.h`, and its include path goes through the `meeting_service_components/` directory. The guide's own example shows it in use: the header file `ClosedCaptionControllerEventListener.h`, which declares a listener class derived from `ZOOMSDK::IClosedCaptionControllerEvent`, includes `<meeting_service_components/meeting_closedcaption_interface.h>` along with the standard `<functional>` header.